**Which Zoom Meeting SDK Unreal package the Zoom plugin observed**

The Zoom plugin is a partner-built Claude plugin for planning, building and debugging Zoom integrations, kept in the GitHub repository anthropics/knowledge-work-plugins. Under `skills/meeting-sdk/unreal` it includes a reference titled "Unreal Versioning and Compatibility", which records the state of the Zoom Meeting SDK package for Unreal Engine as it was observed locally.

The local package had version `v6.1.5.43366` and was paired with Unreal Engine `v5.4.3`. Its package name was `zoom-meeting-sdk-unreal-engine-6.1.5-full`. Two version numbers therefore describe this one package: the number of the Unreal wrapper, which exposes the Meeting SDK to Unreal projects, and the number of the engine itself.

In the workspace snapshot that the reference describes, this Unreal wrapper version was behind the current mobile and desktop Meeting SDK package streams. The finding is tied to that snapshot and reports what was seen at that point.

Two of the reference's compatibility practices deal directly with these numbers. The first concerns order of work: Unreal Engine version compatibility should be validated before the SDK is integrated. The second concerns record keeping: a version matrix should be maintained across three dimensions, given as "Unreal Engine version x wrapper version x Meeting SDK behavior". For the observed package, an entry in such a matrix would begin with engine `v5.4.3` and wrapper `v6.1.5.43366`, followed by the Meeting SDK behavior found with that pair.